**When a Claude response asks for three tools at once, do I send back three separate user messages?**

Send one user message that holds all three results. In a hand-written loop on the Claude API, walk through every `tool_use` block (a tool request) in `response.content` and build one `tool_result` for each. Then append the assistant's content to the conversation, followed by the single results message. With the Python SDK, where `run_tool` is your own dispatcher:

```python
tool_results = []
for block in response.content:
    if block.type == "tool_use":
        result = run_tool(block.name, block.input)
        tool_results.append(
            {
                "type": "tool_result",
                "tool_use_id": block.id,
                "content": json.dumps(result),
            }
        )

messages.append({"role": "assistant", "content": response.content})
messages.append({"role": "user", "content": tool_results})
```

The next `client.messages.create()` call then receives the updated `messages` list.